**Q: How often should we run LLM vulnerability scans, and when do we stop?**

Anthropic's guide "Using LLMs to secure source code" (May 27, 2026) treats the first iteration with a codebase differently from ongoing scanning. On the first iteration, run the find-and-fix loop (discover, verify, triage, patch) multiple times. Decide when to stop by weighing two things: the number of net-new findings and your risk tolerance for that particular system. A run with zero new findings is not something to count on, since the guide notes that models are stochastic and large codebases can have a long tail of vulnerabilities. After that first iteration, the guide recommends continuing to scan either periodically or whenever the code meaningfully changes.